**How do I trace invalidated thinking blocks back to specific code in my harness?**

Diff the first-break pair, meaning the two requests between which the conversation first lost its reasoning. On Claude API models with preserved thinking (Claude Fable 5.2, for example), changing anything already sent invalidates the `thinking` blocks after the change. Running `prefix_diff.py` on that pair prints one attribution line for each edit to the already-sent prefix:

```
system[0] changed at char 78
messages[0] (user) content[0] (text) changed
messages[2] (user) content[1] (text) removed
```

Every line maps to one site in the harness code. Output like this means three edits to hunt down: one in the system prompt, one in the opening user message, and one removed text block in `messages[2]`. Do this for each conversation that breaks.